**The `renew-now` Job for MCP tunnels on Helm**

`renew-now` is a one-off Kubernetes Job, created from the renewal CronJob, that renews the server certificate of a Claude Enterprise MCP tunnel on Helm. Use it only when the setup component issues the certificate. You create it, wait up to 120 seconds, read its log and delete it:

```bash
kubectl -n mcp-tunnel create job renew-now --from=cronjob/mcp-tunnel-cert-renew
kubectl -n mcp-tunnel wait --for=condition=complete job/renew-now --timeout=120s
kubectl -n mcp-tunnel logs job/renew-now
kubectl -n mcp-tunnel delete job renew-now
```

If the last setup run failed, run setup again first.